The finance lead at a podcast-transcription service wants a weekly chart of Claude consumption and spending. A developer has been adding up numbers by hand in a spreadsheet, and his first automated attempt, made with the app's `roles/claude.user` identity, returned HTTP 403.

Claude Models on Google Cloud (Anthropic managed) has usage and cost report routes, governed by two Google Cloud IAM permissions:

| Permission | Routes |
| --- | --- |
| `usageAnalytics.list` | `GET /v1/organizations/usage_report/messages` and `GET /v1/organizations/analytics/usage` |
| `costAnalytics.list` | `GET /v1/organizations/analytics/cost` |

The User role can send messages, but it holds neither of these. Nor does `roles/claude.viewer`, even though both are read-only `list` permissions. Of the three predefined roles, `roles/claude.admin` is the single one that includes `usageAnalytics.list` and `costAnalytics.list`, so the reporting job should call the routes with an identity granted that role on the Google Cloud project.